Moments after saving a new entry in her DNS provider's control panel, an indie developer wonders whether it is live yet. She would rather know before she tries to log in and publish her note-taking MCP server.

For DNS authentication with the official MCP Registry (in preview), she can verify the MCPv1 TXT record before running `mcp-publisher login dns`:

```bash
dig TXT example.com +short
# Expect a record like:
# "v=MCPv1; k=ed25519; p=CmELkdW27Q+pySZRD1ezkXAG/SbeDhGWAjtuKKMKixg="
```

If no MCPv1 record appears, she should check the record's name and value at the DNS provider. After correcting it, she has to allow for DNS propagation and cached responses. One more query catches a misplaced record: if `dig TXT _mcp-auth.example.com +short` returns the proof record but `dig TXT example.com +short` does not, it is published at the wrong name.